Creating, listing and deleting bank feed rules each have a tool named for the action: `bank_feed_create_rule`, `bank_feed_list_rules` and `bank_feed_delete_rule`. Transaction import is split across a start tool and a check tool, `bank_feed_transaction_import_start` and `bank_feed_transaction_import_check`. Claude gets these five tools from the Intuit Accountant Suite connector, the marketplace listing aimed at accounting and bookkeeping firms with QuickBooks clients.